The **Check prompts and tool calls** switch in Claude Enterprise Inference hooks, when turned off, stops text extracted from uploaded files from reaching the AI security server (the organization's endpoint for allow or deny verdicts) through prompt frames. Three other things stop arriving too: members' prompts, tool calls, and text that an app puts in a message. The server checks none of them in that state. Organizations on a HIPAA-ready Enterprise plan, and a few other organization types, can't turn this switch off.